**Package-level instructions in a monorepo**

Sofia, a frontend developer, keeps lint rules at `packages/foo/.claude/skills/lint/SKILL.md`, and her monorepo has no such folders at its root. Her agent starts with no skills listed, and having it `cat` a file in that package changes nothing.

Claude Managed Agents (beta `managed-agents-2026-04-01`, Anthropic-hosted `anthropic_cloud` environments only) finds nested skills lazily. A skill is an instruction folder containing `SKILL.md`, and at session start only those under the root `.claude/skills/` of a mounted GitHub repository are announced. Once the agent reads a file under `packages/foo/` with the built-in `read` tool, the harness notices the nested `.claude/skills/` directory and surfaces `lint` for the rest of the session.

Reading the same file through bash with `cat` does not trigger this discovery, because only the `read` tool does. Sofia asks the agent to open a file in that package with `read`.